A yoga studio owner wants a booking app for her classes but has never written a line of code. Several app-building platforms in the Powered by Claude directory on claude.com are options, as their listings describe them. Anything is a conversational coding platform that turns plain English into production-ready apps, handling mobile, web, design, AI, backend, databases, auth, hosting and payments. Bolt.new creates apps and websites through AI chat. Bubble combines AI with visual development so that anyone can launch web and mobile apps without code. Base44 is aimed at organizations, which it enables to rapidly build secure, AI-powered web applications while maintaining scalability, security and control. If she wants to take payments for classes, Anything's listing names payments among the things it handles.